**Q: What languages can I write the Claude Desktop status line program in? I'd like Python.**

For Claude Desktop on third-party (3P), the rule is about file type. On macOS and Linux, the status line program must be an executable file, such as a compiled program or a script that starts with `#!`. On Windows, it must be an `.exe` file or a `.ps1`, `.cmd`, or `.bat` script.

A Python script fits the `#!` form on macOS and Linux, with two precautions. Claude Desktop doesn't check the interpreter that the `#!` line names, so install the interpreter where users can't change it. Python also runs code from the user's folders unless you start it with `-I`:

```python
#!/usr/bin/python3 -I
```